**Stopping Claude Code's model switch after a safety classifier flag**

Claude Code has an automatic model switch for the case where a safety classifier flags a request. In settings, that behavior is governed by `switchModelsOnFlag`. To turn the switch off through the environment instead, give `CLAUDE_CODE_DISABLE_REFUSAL_FALLBACK` the value `1`. Under the `env` key of a settings file such as `~/.claude/settings.json`, the entry applies every time `claude` runs:

```json
{
  "env": {
    "CLAUDE_CODE_DISABLE_REFUSAL_FALLBACK": "1"
  }
}
```